Timing matters when an admin tightens what Claude can reach during a busy support shift. If Claude has been checking `status.example.com` in a long-running Slack thread, a new restriction on that host applies there in roughly a minute, just as it does in threads opened afterward. This is how edits to domain entries behave. They are the allow and block rules in a Claude Tag Bundle, editable with the beta Claude Tag API on Claude Enterprise. Plan each edit with Claude's in-progress work in mind.